When the only goal is to read the text of a Word (.docx) file, converting it to markdown is the route that Claude's docx skill specifies. The conversion keeps the document's structure and can display tracked changes, controlled by a `--track-changes` flag set to `accept`, `reject` or `all`:

```bash
# Convert document to markdown with tracked changes
pandoc --track-changes=all path-to-file.docx -o output.md
```

The tool doing this work is pandoc, and the command appears in the docx skill example in Anthropic's guide "How to create Skills."